Lucía runs an investment club and generates its holdings spreadsheet with a short Python script. Afterwards she spends her evening coloring losing positions red and inserting charts by hand, because she would rather not write spreadsheet styling code.

With Anthropic's Excel skill, selected by `skill_id` `"xlsx"`, those finishing steps can be requested in plain language inside the prompt. The portfolio example in the Claude Cookbook notebook "Claude Skills for financial applications" includes these lines:

```text
Apply conditional formatting: green for gains, red for losses.
Add a bar chart showing top 5 holdings by value.
Include a pie chart of sector allocation.
```

The first two lines close the description of the "Portfolio Overview" sheet, and the third follows the sector data on the "Sector Analysis & Risk" sheet. The notebook runs on `claude-sonnet-5-5` with Anthropic's Python SDK 2.0.0 or later and an Anthropic API key.